A coworking operator's developer wants to label rooms, and needs to see which labels exist before making another. In the Zoom Rooms API these labels are tags. The Zoom plugin's `rooms.md` reference in the anthropics/knowledge-work-plugins repository puts listing and creation on the same path, separated by method.

```
GET  https://api.zoom.us/v2/rooms/tags
POST https://api.zoom.us/v2/rooms/tags
```

`GET /rooms/tags` lists all Zoom Room tags, and its operation ID is `listZoomRoomTags`. `POST /rooms/tags` creates a new Zoom Rooms tag, and its operation ID is `createZoomRoomTag`. Neither path contains a room ID. Assigning tags to a room is listed as a separate operation, `PATCH /rooms/{roomId}/tags`. The developer confirms the scopes for each call on its Zoom API Hub operation page before writing the code.